**Q: What are my options for shipping Zoom Cobrowse, and which one lets me control the PIN myself?**

There are two distribution patterns, as laid out in the Zoom plugin's Cobrowse preflight runbook in the anthropics/knowledge-work-plugins repository. The CDN path pairs the customer SDK with an agent desk that Zoom hosts and that you embed as an iframe. The npm path is a custom integration, and on that path BYOP mode is required for custom PIN control. If you want control over the PIN, you are looking at npm with BYOP mode. The runbook warns that using the npm agent integration without BYOP expectations leads to flow mismatches, so confirm which pattern you are on before debugging further.